MCP elicitation is a feature supported in Claude Code since version 2.1.76. It lets MCP servers request structured input mid-task through an interactive dialog, which uses either form fields or a browser URL. Two hooks came with it, `Elicitation` and `ElicitationResult`, and they can intercept and override responses before those responses are sent back.